The `date_format` parameter of `get_current_datetime`, an example Python tool function that Claude can call in a Claude API application, lets Claude request the time in different formats. Its default value is `"%Y-%m-%d %H:%M:%S"`, which produces year-month-day hour:minute:second. Passing `"%H:%M"` narrows the output to hour and minute.

```python
def get_current_datetime(date_format="%Y-%m-%d %H:%M:%S"):
    if not date_format:
        raise ValueError("date_format cannot be empty")
    return datetime.now().strftime(date_format)

# Default format: "2024-01-15 14:30:25"
get_current_datetime()

# Just hour and minute: "14:30"
get_current_datetime("%H:%M")
```